**On a brand-new user's first conversation nothing has been saved yet. I figured my handler should answer Claude's `view` of `/memories` with a "path does not exist" error. Right?**

No. With Claude's memory tool, viewing `/memories` for the first time on an empty store is a normal case and not an error.

`BetaLocalFilesystemMemoryTool`, the local-filesystem implementation in the Python and TypeScript SDKs, shows how to treat it. It creates the memory root ahead of Claude's first call. Its answer is the usual listing header plus one line with the size and path of the empty directory itself:

```text
Here're the files and directories up to 2 levels deep in /memories, excluding hidden items and node_modules:
{size}\t/memories
```

A custom handler can return the same shape.